**Q: What's the minimum setup for getting Claude to delegate to subagents?**

Supply the subagent tools and describe them well in your tool definitions. A subagent is a specialized helper to which Claude hands part of a task, and Claude's latest models orchestrate subagents natively. They recognize when a task would gain from delegation and delegate proactively, with no explicit instruction required. Once well-defined tools are available, let Claude orchestrate naturally.

Keep an eye out for too much delegation. Claude Opus 4.6 has a strong tendency to use subagents where a direct approach would do, and Claude Opus 5 delegates more readily than prior models. If you see that, add prompt guidance on when subagents are and aren't warranted.